A tech lead reviews Claude's proposed approach inside VS Code before any refactoring begins. He wants to know when a draft is ready for his remarks, and what happens to the view if he turns the proposal down.

The answer lies in the VS Code plan preview, which Claude Code 2.1.47 improved in three ways. First, the preview auto-updates as Claude iterates, so he sees the plan change. Second, commenting is enabled only when the plan is ready for review, so he can't comment earlier than that. Third, the preview stays open when he rejects the plan, so that Claude can revise it.

In practice he watches the plan update, adds comments once commenting is enabled, and rejects the plan if it needs another pass.